**Rate limits of the Claude for Government Analytics API**

The Analytics API's rate limits apply per Claude for Government organization: about 60 requests per minute across all its keys, and four requests at the same time. A request over either limit returns a 429 error. When this beta API returns a 429 or 503 with the code `rate_limited`, `too_many_in_flight`, or `reports_unavailable`, wait the number of seconds given in the `Retry-After` header and then try again.